A support engineer has two questions in one afternoon. First she needs every mention of one exact error string. Later she wants to understand, in general terms, how her team thinks about escalations. The first needs precise matching and the second needs matching by meaning.

The `search` skill in Anthropic's enterprise-search plugin distinguishes the two for chat and knowledge base sources. It tells Claude to use keyword search for exact matches in both. For other needs it points to semantic search, which looks for meaning instead of identical words: natural-language queries in chat when appropriate, and semantic search for conceptual questions in a knowledge base.

Her error string therefore calls for keyword queries in chat and in the knowledge base. Her escalation question is conceptual, so it calls for semantic search in the knowledge base and, when appropriate, a natural-language query in chat.